**Code review: a Streamlit chat handler for a Claude support agent (Python)**

The code under review belongs to a customer support chatbot built on the Claude API. It takes the user's message in Streamlit and shows the reply:

```python
if user_msg := st.chat_input("Type your message here..."):
    st.chat_message("user").markdown(user_msg)

    with st.chat_message("assistant"):
        with st.spinner("Eva is thinking..."):
            response_placeholder = st.empty()
            full_response = chatbot.process_user_input(user_msg)
            response_placeholder.markdown(full_response)
```

Here `chatbot` is the application's own object that sends the conversation to Claude.

**Comment 1: the customer waits for the whole reply.** The placeholder is filled once, after `process_user_input` returns. If replies may run long, consider streaming, which delivers the text piece by piece. The change involves calling the Anthropic Streaming API, making the front end accept incoming chunks of text, rendering every chunk on arrival so that it looks like live typing, and adding a way to save the complete response.

**Comment 2: keep the finished text.** When you add streaming, do not drop that final item. Storing the full response is what allows users who navigate away to view it when they return.

**Comment 3: this is a test interface.** Python functions called within Streamlit are fine for trying the chatbot out, but a real-time support deployment requires an API service. Plan for an API wrapper around the chatbot code, plus a user-friendly web UI for customers. Flask or FastAPI, for example, can turn the code into an HTTP service, which could take the user's input and send back the entire Assistant response.